**Worked example: writing and reading back the ralph-loop state file**

The ralph-loop plugin for Claude Code keeps its state in `.claude/ralph-loop.local.md`. According to the plugin-settings reference in Anthropic's plugin-dev toolkit, `scripts/setup-ralph-loop.sh` creates that file from three positional arguments:

```bash
#!/bin/bash
PROMPT="$1"
MAX_ITERATIONS="${2:-0}"
COMPLETION_PROMISE="${3:-}"

# Create state file
cat > ".claude/ralph-loop.local.md" <<EOF
---
iteration: 1
max_iterations: $MAX_ITERATIONS
completion_promise: "$COMPLETION_PROMISE"
started_at: "$(date -Iseconds)"
---

$PROMPT
EOF
```

Suppose the script is given the prompt `Fix all the linting errors in the project.`, the number `10` and the promise `All tests passing and build successful`. The YAML frontmatter, meaning the block between the two `---` lines, then holds `iteration: 1`, `max_iterations: 10`, the promise in double quotes and a start timestamp. The prompt becomes the markdown body. Had the second and third arguments been left off, the iteration limit would be 0 and the promise an empty string.

Reading the file back takes two precautions. Because the heredoc wraps the promise in quotes, a parser has to remove them; YAML accepts `field: value` and `field: "value"` alike, so the reference strips them this way:

```bash
sed 's/^"\(.*\)"$/\1/'
```

The prompt itself may contain a `---` line. The range command `sed -n '/^---$/,/^---$/{ /^---$/d; p; }'`, used for frontmatter, assumes the file has exactly two such markers. For the body, the reference prefers awk, which copes with `---` inside the text:

```bash
awk '/^---$/{i++; next} i>=2'
```